An agent is midway through a session and needs what a Claude API call returns, but that call has to come out of its `limited` cloud sandbox. In Claude Managed Agents (beta), the answer is to have your application make the call. Give the agent a narrowly scoped way to request it, and have the application check the input that arrives. The mechanism for this is a custom tool that your application runs.